# Plugin developer's notes: iterating on a stdio MCP server in Claude Code

While you build a Claude Code plugin that ships a stdio MCP server, failed connections are remembered. For 15 minutes after a failure, Claude Code skips the server with a message beginning `Skipping connection (recent failure cached`.

**Leaving the session open doesn't help.** A session that skipped the server carries on without its tools, and the end of the 15 minutes triggers no retry inside it. The automatic retry belongs to a new session or `claude -p` run that starts 15 minutes or more after the latest failed connection.

**Editing the server entry bypasses the wait.** Three fields count: `command`, `args` and `env`. Change any of them in the plugin's `.mcp.json` or `plugin.json`, then start a session or `claude -p` run that loads the changed entry. Claude Code attempts the connection there, however recent the failure was.

**Reconnecting suits fixes made outside the entry.** Suppose the bug was in the server's own code and the entry needs no change. Ask for a reconnect directly:

| Where you test | What to do |
| :- | :- |
| Interactive Claude Code session | Run `/mcp`, pick the server, choose **Reconnect** |
| Agent SDK application in TypeScript | Call `reconnectMcpServer()` with the server's name |
| Agent SDK application in Python | Call `ClaudeSDKClient.reconnect_mcp_server()` with the server's name |

If the forced attempt fails, Claude Code reports that attempt's error in place of the skip message, which gives you the detail to debug from.